Anything a worker process is permitted to touch, and any network it can reach, is also open to the agent's shell commands in self-hosted Claude Managed Agents. Workers are the programs that execute tools, and they place no barrier around the shell, so protection depends on the container, pod or VM surrounding them. The agent tool that carries this access is `bash`.